Ralph Loop, a plugin that runs Claude repeatedly on the same prompt, creates autonomous improvement cycles, according to its listing in the Claude plugin marketplace. The listing calls the loops self-referential: Claude reads its own past work to inform improvements. Within these cycles, the listing says, Claude can refine its work based on test failures and previous attempts, which forms a feedback loop for autonomous problem-solving.